A greenhouse monitoring service written in Go asks Claude to interpret sensor readings every twenty minutes, each time with the same long horticulture guide as its system prompt. The developer marked the guide for reuse, yet the gap between calls outlasts the default lifetime of the stored copy.

Prompt caching on the Claude API has a default TTL (time to live) of 5 minutes, which is what `anthropic.NewCacheControlEphemeralParam()` gives in the Anthropic Go SDK. A 1-hour TTL is also available and covers a twenty-minute interval. To get it, build the struct directly and set its `TTL` field:

```go
System: []anthropic.TextBlockParam{{
    Text:         growingGuide,
    CacheControl: anthropic.CacheControlEphemeralParam{TTL: anthropic.CacheControlEphemeralTTLTTL1h},
}},
```

The constant is spelled `CacheControlEphemeralTTLTTL1h`, with "TTL" written twice.